A freelance developer named Tunde has been hired by a music school to add video lessons to its GTK scheduling program on Linux. Before quoting a price, he needs a short list of the work that embedding the Zoom Video SDK for Linux will involve.

The Qt/GTK Integration (Linux) example in the Zoom plugin for Claude, part of the `anthropics/knowledge-work-plugins` repository on GitHub, gives three items for native UI apps:

1. Integrate SDK init/join into the app's lifecycle, meaning that initializing the SDK and joining become part of how the scheduling program runs.
2. Render video into the app's window surface.
3. Handle threading carefully.

These steps apply to Tunde's job because the example is meant for embedding the Linux SDK into an existing native desktop UI, which the school's program is. He can turn each item into a line of his estimate.